**I want an alert on log lines for sessions that risk detection skips. Which strings? Self-hosted Claude Managed Agents.**

Match these four, which name the sessions involved:

- `call failed`
- `no usable reply`
- `session not reviewed`
- `session left out`

The log is the place for this, because the risk detection page shows only a count, such as **Last checked 6 of 9 sessions**.

A skipped session can have several causes. Risk detection leaves out sessions that are too large, and it leaves sessions out when the check reaches a limit. Watch the trend as well: a gap that grows can mean that the server lost access to the model. On `call failed` lines, `status` is your inference provider's answer.